Streaming targets perceived response time, the wait as the user experiences it, in a Claude support chatbot. It applies when responses are potentially lengthy. With streaming in place, users receive the answer progressively and do not have to wait until the entire response has been generated. Implementing it in that situation can improve both user engagement and user satisfaction.